**I can never remember which ID comes first in the nested update methods of the Anthropic Ruby SDK for Managed Agents. Is there a pattern?**

There is, for both of these beta Claude Managed Agents calls. The ID of the object you are changing goes first, as a positional argument. The ID of the parent that contains it follows as a keyword.

```ruby
client.beta.vaults.credentials.update(
  credential.id,
  vault_id: vault.id,
  auth: {
    type: "mcp_oauth",
    access_token: "xoxp-new-...",
    expires_at: "2026-05-15T00:00:00Z",
    refresh: {refresh_token: "xoxe-1-new-..."}
  }
)

client.beta.sessions.resources.update(
  repo_resource_id,
  session_id: session.id,
  authorization_token: "ghp_your_new_github_token"
)
```

A credential lives inside a vault, so `credential.id` leads and `vault_id:` names the vault. A mounted repository is a resource of a session, so `repo_resource_id` leads and `session_id:` names the session. The values you are changing come after those as further keywords.